**Q: My MCP server works fine, but I want one of its tools to show a form right in the chat. Does Anthropic have anything that walks me through that?**

Yes. The `mcp-server-dev` plugin in Anthropic's GitHub repository anthropics/claude-plugins-official includes a skill called `build-mcp-app`, at version 0.1.0. It helps you build an "MCP app", which means adding interactive UI widgets to an MCP server so that forms, pickers, dashboards or confirmation dialogs render inline in the conversation.

The skill is meant to come after the plugin's `build-mcp-server` skill has settled the deployment model. It can also be used directly when you already know you want UI widgets, which is your situation.